**Q: People keep telling me to "use RAG" for my Claude help desk bot. What does that actually involve?**

RAG stands for Retrieval Augmented Generation. For a Claude customer support chatbot, it starts with turning your information into vector representations using an embedding model. The embedding models from Voyage AI by MongoDB are one example of what you can use for this step.

Once the information is in that form, your system can retrieve dynamically: for each incoming query, it pulls the material relevant to that question. Each prompt to Claude then carries that selection instead of every piece of context you have, which can give you a more scalable and responsive system. A worked example is in the RAG recipe at https://platform.claude.com/cookbook/capabilities-retrieval-augmented-generation-guide.